`sc.pp.highly_variable_genes` is the scanpy call behind Step 2, selection of highly variable genes (HVGs), in the sysVI workflow of the bio-research plugin's scvi-tools skill. It keeps 4,000 genes, because cross-system work calls for more genes, and sets `batch_key="system"` so that the system is considered. As an optional check before subsetting, the workflow suggests confirming that the HVGs are expressed in both systems.

```python
sc.pp.highly_variable_genes(
    adata,
    n_top_genes=4000,
    flavor="seurat_v3",
    batch_key="system",
    layer="counts"
)
adata = adata[:, adata.var["highly_variable"]].copy()
```